# Organization-owned and member-owned plugins compared

Claude Enterprise plugins live either in one of the organization's marketplaces or in a member's personal marketplace. The Plugins API uses one object for both, and several fields behave differently by owner.

| Field | Organization-owned | Member-owned |
| --- | --- | --- |
| `owner` | `{"type": "organization"}` | `{"type": "user", "user_id": "user_..."}` |
| `name` | Fixed | Changes if the member renames the plugin in claude.ai |
| `organization_installation_preference` | The organization-wide value | `null` |
| `organization_installation_preference_inherited` | Whether the value comes from the marketplace's default | `null` |

In both columns, `name` is unique only inside its marketplace, so the same name can occur elsewhere in the organization.

This Python SDK call lists only the organization-owned group:

```python
client = anthropic.Anthropic()

plugins = client.organization.plugins.list(owner_type="organization", limit=20)

for plugin in plugins:
    print(f"{plugin.id}: {plugin.name}")
```

## Owner is separate from creator

`created_by` records who made the plugin. A person working in claude.ai appears as a `user_actor` with `user_id` and `email_address`, and the address might be `null`. An API key appears as an `api_actor` with `api_key_id`. Further actor types might appear.

## Plugins synchronized from Git

Git synchronization affects two things. First, `created_by` is `null`, the value used when no creator is recorded. Second, the plugin has an entry in `marketplace.json`, the file listing the marketplace's plugins. That entry sets `name` and can also set `displayName`, `description`, and `version`, which a plugin otherwise declares in its manifest. The API's `name`, `display_name`, `description`, and `manifest_version` can therefore disagree with the plugin's own `plugin.json`. The last three fields are `null` when nothing is declared.